Uninstalling a Claude Code plugin can leave dependencies that were installed automatically and that no remaining plugin needs. They can be cleared in the same command. A confirmation prompt comes first, so a script running where stdin or stdout isn't a TTY must add `-y` (or `--yes`) to skip it. Such a script also has to do without JSON output, because `--json` isn't allowed in this combination. The option that does the cleanup is `--prune` on `claude plugin uninstall`.